`analysis/$system/equivalence/cases.json` is the file in which the code-modernization plugin's `modernize-transform` command has Claude list pairs of legacy and new outputs. It applies when the legacy code can run locally: Claude runs both systems on the same inputs and saves each side's output in its own folder.

```
analysis/$system/equivalence/legacy/
analysis/$system/equivalence/new/
analysis/$system/equivalence/cases.json
```

Paths inside `cases.json` are relative to the `equivalence` folder, and the file's schema is given at the top of the plugin's `scripts/compare.py`.